**Disable API Key with curl**

The Claude API's Disable API Key endpoint can be called with curl as shown below. The call is a POST with no request body, so it sets `Content-Length: 0`. The variable `$API_KEY_ID` holds the ID of the key being turned off, and `$ANTHROPIC_API_KEY` holds the credential sent as a bearer token.

```bash
curl https://api.anthropic.com/v1/organizations/api_keys/$API_KEY_ID/disable \
    -X POST \
    -H 'Content-Length: 0' \
    -H 'anthropic-version: 2026-10-21' \
    -H "Authorization: Bearer $ANTHROPIC_API_KEY"
```